**Before I design a table for it: what fields does a Claude Academy enrollment record have?**

The List Academy Enrollments endpoint (`GET /v1/organizations/academy/enrollments`, Claude Enterprise organizations only) returns a `data` array of `AcademyEnrollment` objects. Each has nine fields: `type`, `id`, `actor`, `badge_issued_at`, `course_id`, `course_title`, `created_at`, `status` and `updated_at`. The `type` is `"academy_enrollment"`, and `id` is a tagged ID that begins with `acen_`. Plan for nesting, since `actor` and `status` are objects rather than strings.

```json
{
  "id": "acen_01HXYZABCDEFGH",
  "actor": {
    "email_address": "user@example.com",
    "type": "user_actor",
    "user_id": "user_01WxYzAbCdEfGhJkMnPqRsTu"
  },
  "badge_issued_at": "2026-12-08T18:04:10Z",
  "course_id": "acco_tk9do23ky8ac",
  "course_title": "Claude Code 101",
  "created_at": "2026-12-03T16:20:00Z",
  "status": {
    "type": "enrolled"
  },
  "type": "academy_enrollment",
  "updated_at": "2026-12-08T18:04:10Z"
}
```